What went into a tool call and what came out of it are controlled by different variables in Claude Code's detailed beta tracing for OpenTelemetry. Setting `OTEL_LOG_TOOL_CONTENT` records the result as `new_context`, except for `REPL` and `Poll`, which run Code Mode code. Setting `OTEL_LOG_TOOL_DETAILS` records the serialized input as `tool_input`. Each lands on the `claude_code.tool` span, so viewing both takes both variables. First enable the mode with `ENABLE_BETA_TRACING_DETAILED=1` and `BETA_TRACING_ENDPOINT`, for debugging and not production; interactive CLI sessions also depend on allowlisting. These fields are outside the stable schema and get cut beyond the default 60 KB limit.